Making a purchase or sharing personal data are examples of the irreversible or costly actions for which Claude still stops and asks the user first. Together with a separate check that blocks consequential actions that don't match the original request, this meaningfully lowers the risk from prompt injection (malicious instructions hidden in web content) without removing it, according to Anthropic. Both measures belong to the Claude in Chrome browser extension.